**After Claude updates a task, how do I know what changed and whether it worked?**

The `TaskUpdate` tool in the TypeScript Agent SDK reports this through `TaskUpdateOutput`. Three fields are always there: `success` (a boolean), `taskId`, and `updatedFields`, an array naming the fields that changed. Two are optional: `error`, and `statusChange`, an object with `from` and `to` strings.

```typescript
// output is a TaskUpdateOutput
if (output.statusChange) {
  const { from, to } = output.statusChange;
  console.log(`${output.taskId}: ${from} -> ${to}`);
}
```

As of Claude Code v2.1.268, bundled from SDK v0.3.268, only Claude Opus 4.7, Claude Sonnet 4.6, Claude Haiku 4.5 and earlier models have `TaskUpdate` by default. You opt in for any other model.